**Q: What changed for workflows in Claude Code 2.1.323? Mostly I want to know what happens if one hits my usage limit in the desktop app.**

In the desktop app's Code tab, a workflow now pauses when it reaches a usage limit and continues after the limit resets. That behavior arrived in Claude Code 2.1.323.

The same release made a second workflow change, about what counts as your request. An app can mark a prompt as not typed. Since 2.1.323, a prompt marked that way no longer reaches the workflow's agents as the user's request.